**Incident write-up: a Claude API demo fails with 401 errors after 24 hours**

*What happened.* On Monday morning, Lena created a Developer API key, the secret sent with each request to Claude, at `platform.claude.com/keys/api-keys` in the Claude Console. She picked the 1 day preset for a demo that later slipped to Wednesday. From Tuesday morning on, every request returned a 401 `authentication_error`.

*Why no one was warned.* Anthropic sends the key's creator an email ahead of expiration only when the key lasts at least 3 days. A 1 day key falls under that threshold, as does a 3 hour key.

*Why the key couldn't be rescued.* Extending it on Monday night was never possible, since a key's expiration is fixed at creation. After it lapsed, deleting it was the only action left, because an expired key can't be switched back on. Lena restored access by creating a new key.

*Choosing the replacement's expiration.* The Console offers presets of 3 hours, 1 day, 7 days, and 30 days, a custom date and time, and **Never**, which is meant for keys stored in a secrets manager and rotated by their owner. This organization has a maximum expiration policy, so **Never** wasn't offered, and presets and custom dates were capped at that maximum. The 7 days preset fell within the limit and qualifies for the warning email, so Lena chose it.

*Follow-up actions.*
1. Before each demo, check the key's expiration in the Console's API keys table.
2. Read `expires_at` from the Admin API's List API Keys or Retrieve API Key responses, and rotate keys ahead of that time.